Priya runs a two-person translation agency and pays for a Claude subscription that she uses in the browser every day. Her nephew offers to write a small script that sends client documents to Claude automatically, and she assumes that her subscription payment already takes care of it.

The script would use a different product from the one she pays for. Claude paid plans and the Claude Console are separate products designed for different purposes. A paid plan serves chatting with Claude on the web, desktop, and mobile. The Claude Console is Anthropic's developer platform, which supplies API keys for applications and integrations, and Claude API usage is billed separately from the subscription.

For the script, Priya needs to set up Claude Console access in addition to her plan. If her plan is Claude Max, Ultra, or Team, it includes monthly credits for the Claude API.